**Q: Put `egressProxyUrl` and `deploymentMode` in my Claude Desktop bootstrap response. Neither took effect. Bug?**

This is expected behavior. Claude Desktop ignores a small set of keys when they arrive from a bootstrap server, the HTTPS endpoint that returns a user's configuration:

- `egressProxyUrl` and `egressProxyPacUrl` are read only from device management or the local configuration file. The app may need the network proxy to reach your endpoint in the first place.
- `deploymentMode` is read from the device only.
- `disableWslSessions` is read from an MDM (mobile device management) profile only.

Remove these keys from your response and set them on the device through the channel listed for each.